Among the rollback tasks that the old configuration files don't handle is one that keeps self-hosted Claude Managed Agents from stalling. It applies when the release that you return to is 0.18.0 or earlier. Check what the deployment sits behind: if it's PgBouncer at version 1.26 or later and it runs in transaction mode, move it out of that mode as part of the rollback.